To decide how one team authenticates to its connectors, a Claude admin using Enterprise-managed auth (Team and Enterprise plans) can start from the team's custom role instead of from a connector. One choice can cover every connector at once: members either use their own accounts (Individually) or go through each connector's configured identity source (Managed authorization). A third option, Set per connector, allows a different answer for each connector. The control is called "How members connect," and it sits on the role's Connectors tab in Organization settings > Roles.